Claude Tag Bundles are not all editable by API. A Bundle is a named set of access, with optional instructions, that Claude uses in Slack channels or workspaces. For many Bundles, the Claude Tag API can change parts such as instructions, GitHub repositories, plugins, credentials, and domains. Certain Bundles are outside its reach, and their contents are edited in claude.ai instead. The API is in beta, and only Claude Enterprise organizations have it.